**Steps to make macOS ask for mic permission again for Claude Code?**

*Terminal not listed in Microphone settings, so `/voice` can't record. Exact sequence, please.*

Getting a new macOS prompt for Claude Code voice dictation takes three steps, in this order:

1. Reset the terminal's microphone permission, substituting its bundle identifier (`com.apple.Terminal` for the built-in Terminal, `com.googlecode.iterm2` for iTerm2):

   ```
   tccutil reset Microphone <bundle-id>
   ```

2. Quit the terminal with Cmd+Q and launch it again. Closing its windows is not enough, since macOS won't re-prompt a running process.
3. Start Claude Code, run `/voice`, and allow microphone access when macOS asks.

Keep the bundle ID in step 1, because the command without it revokes microphone access from every app on the Mac.